**Q: I build for iOS and Android. Could the platforms' device checks stop someone from impersonating my MCP client on localhost?**

They could. SEP-991, a Model Context Protocol (MCP) proposal created 2025-07-07, names iOS DeviceCheck and Android Play Integrity as platform-specific attestations that could address localhost impersonation of clients using Client ID Metadata Documents (JSON descriptions hosted at an HTTPS `client_id` URL). That attack means presenting your metadata URL, binding to your localhost port and intercepting the authorization code.

You would run a backend service that consumes the DeviceCheck or Play Integrity signatures and returns a JWT usable as `private_key_jwt` authentication for the `token_endpoint_auth_method`. The limitation is that these attestations are not universally available. SEP-991 is Final and historical; the current MCP specification is authoritative.